Changing a Claude Tag Bundle credential is all or nothing: when one field is refused, no field gets stored. Fields omitted from the request keep their current values, and the credential's identifier stays the same. The call is a POST to `/v1/organizations/claude_tag/bundles/{bundle_id}/credentials/{credential_id}`, which the beta organization API from Anthropic names Update Bundle Credential.